**Code path for a paused server-tool response**

An agent loop built on the Claude API needs a branch for responses that arrive paused. This case can come up when the request includes server tools such as web search. The branch is short: take the paused response without modifying it, pass it back in the next request, and the conversation continues from there. The signal that triggers this branch is the stop reason `pause_turn`. Handle it as a possible outcome, since the API might return it but does not always do so.